Cove's dual-model architecture split work between two Claude models so that the visual AI workspace could have both advanced reasoning and fast response time. Claude 3.5 Sonnet handled much of the core reasoning. Claude 3 Haiku handled real-time interactions where speed and cost are key. Co-founder and engineering lead Mike Chu explained, "After Claude 3.5 Sonnet generates an answer, we immediately trigger Claude 3 Haiku for quick suggestions, creating a seamless experience for users."